A veterinary clinic's software vendor keeps appointment-triage guidance as a loose pile of notes and templates. A developer wants to hand the whole set to an agent as one reusable unit and is unsure what shape it should take.

A custom skill in Claude Managed Agents (beta) fits this. It is a directory containing a `SKILL.md` file plus any supporting files, so the templates can sit next to `SKILL.md` in one directory. The directory is uploaded to the workspace either as a zip archive or as individual files.

Creating the skill returns an ID of the form `skill_*`. The developer keeps that ID, because it is the reference used when attaching the skill to an agent. An entry in the agent's `skills` array looks like this:

```python
{"type": "custom", "skill_id": "skill_01AbCdEfGhIjKlMnOpQrStUv"}
```